The shared gateway at a comic-book studio was tuned for a small web shop. It caps request bodies at 1 MiB, strips unfamiliar headers and automatically retries failed requests of every kind. The studio now wants to route its lettering agent through it.

Each of those habits conflicts with what the self-hosted Claude Managed Agents server on Kubernetes requires of the load balancer or ingress that terminates TLS in front of the `cma-server` Service:

* **Paths and headers:** Request paths and headers must arrive unchanged, so nothing gets stripped or rewritten.
* **Body size:** Request bodies up to 32 MiB must be accepted. If the studio uses the Files API to upload page artwork, uploads need higher limits than that.
* **Retries:** A `POST` that a server already accepted must never be resent, so the blanket retry rule has to be turned off or narrowed for this route.